**Rule enabled in three workspaces. Which one does the token land in?**

The caller decides. A Claude API federation rule (`BetaFederationRule`) binds an external OIDC identity to Anthropic, evaluates its match conditions and mints an OAuth access token for the resolved target. Each minted token is scoped to a single workspace where the rule is enabled. When the rule is enabled for more than one workspace, as yours is, the caller chooses that workspace at exchange time, so the token covers one of the three rather than all of them.

Check membership as well. For rules enabled via `workspace_ids` or `applies_to_all_workspaces`, the target service account must be a member of the chosen workspace, and it is implicitly a member of the default workspace.